**I heard the Compliance API keeps things for 6 years. So a deleted file is recoverable within that window?**

It isn't. The 6-year retention window applies to the file's activity records in the Activity Feed, such as `claude_file_uploaded` and, when one was recorded, `claude_file_deleted`. Those records stay in the feed after the file is removed.

The content is another matter: once the file has been deleted, it is gone, and requesting its ID returns 404 `not_found_error`. Use the feed to trace the file's history, and plan on not getting the content back after a deletion.